Same capabilities, same price, narrower audience: this describes how one Claude model relates to Claude Fable 5.2. It is Fable 5.2 itself, with $8 / MTok input, $40 / MTok output and matching specifications, yet an organization cannot call it unless Anthropic has verified that organization through a verification program such as the Cyber Verification Program. Anthropic gives this verification-gated offering the name Claude Mythos 5.2, with the Claude API model ID `claude-mythos-5-2`.